**`refusal` and the two places a retry can happen**

`refusal` is the `stop_reason` value that the Claude Messages API returns when Claude declined to respond. It arrives in a successful response, not as an HTTP error, and `stop_details` is the field to read alongside it. The refused request can be retried on a fallback model. That retry can take place server-side, or the developer can implement it in their own client. Requests that enable Resumable Messages (beta) follow that feature's steps for refusals.